An administrator who adds an external key on Claude Platform on AWS sends `POST /v1/organizations/external_keys`, and the AWS IAM action for that request is named `RegisterKey`. Confirming the result involves the read routes: the collection, `GET /v1/organizations/external_keys`, takes `ListKeys`, while a single key, `GET /v1/organizations/external_keys/{id}`, takes `GetKey`. If the administrator later calls `DELETE /v1/organizations/external_keys/{id}`, the policy must allow `DisableKey`.